**We're choosing between two designs for a coding agent on Claude Opus 4.8: submit a job and walk away, or go back and forth with the developer. Does the choice affect token spend?**

It can affect both token usage and behavior. The first design is an autonomous, asynchronous agent, which has a single user turn. The second is an interactive, synchronous agent, which has multiple user turns. Claude Opus 4.8 tends to use more tokens in the interactive setting, primarily because it reasons more after user turns.

Those tokens aren't pure overhead: in long interactive sessions, the added reasoning can improve long-horizon coherence, instruction following, and coding capabilities. If you choose the single-turn design, specify the task, intent, and relevant constraints upfront in that first turn.